A market-research tool uses an agent to look up competitor news online, and its developer notices that the token and runtime estimates don't account for the whole cost. The agent runs on Claude Managed Agents, and the missing item is the web search tool. A web search triggered inside a Claude Managed Agents session incurs the standard charge of $10 USD per 1,000 searches.

To budget for it, the developer counts searches as a separate line: 200 searches cost $2 USD. Each search counts as one use however many results come back, and a search that fails with an error is not billed. Search results also count as input tokens at the model's standard rate. On Amazon Bedrock, AWS bills the sessions and these Anthropic rates don't apply.